**A plugin component path that points at nothing**

Claude Code takes each component path in a plugin's `plugin.json` or marketplace entry and resolves it against the plugin root. When nothing exists at the result, the `/plugin` **Errors** tab prints the absolute path it checked, which you can hold up against the files on disk. Correct the path or make the missing directory, then reload:

```text
/reload-plugins
```

For commands the error reads `commands path not found: <absolute path>`, and `skills`, `agents`, and `hooks` get the same message.